**The `ocon_…` value in our database may be out of date. Can I revoke by customer instead?**

You can. Send `user_profile_id` where `connection_id` would go in the request to `https://auth.claude.com/v1/oauth/revoke`, along with your app's client authentication:

```json
{
  "user_profile_id": "uprof_01HV9Z",
  "client_id": "clid_01ABcDeFgHiJkLmNoPqRsTuV",
  "client_assertion_type": "urn:ietf:params:oauth:client-assertion-type:jwt-bearer",
  "client_assertion": "YOUR_CLIENT_ASSERTION_JWT"
}
```

This ends every Linked billing connection that your app has on that user profile. A connection that the customer created after you stored your IDs ends as well, so be sure that you want all of them gone. The response's `revoked_connection_ids` shows which ones the request ended. When you do hold the right `connection_id`, use it, since it ends only that connection. Linked billing is part of Claude Platform OAuth, a beta service.